**Keeping the parts of a prompt clearly separated**

Clearly delineating the different parts of a prompt is a key best practice according to Anthropic, and it affects how variables (input fields for custom data) are placed. A simple variable can go inline in a sentence, as `{{LANGUAGE}}` does in Anthropic's example template for translating code to Python. The longer, more ambiguous `{{CODE}}` variable in that template is wrapped in XML tags instead:

```
<code>
{{CODE}}
</code>
```

Putting variables between XML tags in this way is common in templates from the prompt generator that Anthropic added to the Anthropic Console on May 20, 2024.